Macaly Cloud is a Claude marketplace plugin for building and publishing websites and web apps. Beyond its app, deployment, file and media tools, it provides six others:

```
get_project
list_projects
list_teams
get_messages
run_project_command
skill_info
```

Three of these names refer to projects: `get_project`, `list_projects` and `run_project_command`. The plugin's listing names 20 tools altogether.